Passing `system:` to `$client->beta->agents->update()` changes the system prompt of a Claude Managed Agents agent in PHP SDK 1.0.0+. The agent ID comes first, followed by `version:` and the new prompt. Each version of an agent is immutable, so an update that changes the agent creates a new version, which the returned object exposes as `$updatedAgent->version`.

```php
$updatedAgent = $client->beta->agents->update(
    $agent->id,
    version: $agent->version,
    system: 'You are a helpful coding agent. Always write tests.',
);
echo "New version: {$updatedAgent->version}\n";
```